Inference hooks are a Claude feature that Anthropic announced in beta on August 5, 2026. They let an organization's own security tools check prompts before those prompts reach Claude. Data loss prevention tools are the example Anthropic names: with inference hooks in place, such a tool can examine a prompt ahead of its delivery to Claude. The announcement was filed under the Security department and applies to the Enterprise account type.